The founder of an invoice-matching startup runs her agent on `claude-sonnet-5-6` and lets it consult `claude-opus-5-6` when it gets stuck. Her cost sheet multiplies all session tokens by one model's price and doesn't add up. She is also hunting for a setting to cache the consultations.

In Claude Managed Agents (beta), the consulted model is the advisor, and consultations are billed at the advisor model's rates, here those of `claude-opus-5-6`. Their tokens appear in two places: the advisor thread's usage and the session's totals. She should price the advisor threads' usage separately and avoid adding it on top of the totals, which already include it. Advisor threads have `agent` set to `{"type": "advisor", "model": ...}` in the thread list.

There is no caching setting to find. Advisor-side prompt caching is automatic, and the `advisor` member has only `type` and `model` fields.